Per-rep score variance is how much an eval's score moves between repeated runs (reps) of the same variant. When the baseline of a Claude-powered app swings widely from rep to rep, an apparent win during hill-climbing cannot be distinguished from variance. Two remedies exist: raise the number of reps, or pick a calmer slice of the eval. Either is better than chasing the noise.